**Learning the rules or repairing the code**

Two needs arise around preserved thinking, the Claude API check that invalidates `thinking` blocks after a history edit on models like Claude Fable 5.1 and Claude Haiku 5.5. Someone who wants to understand the check and see how each edit looks in append-only form should use the `migrate` subcommand of `/claude-api`. Someone with a running harness who wants its actual edits found, demonstrated through API responses, fixed individually and measured again, ending with a break profile plus the changes, should run `/claude-api preserved-thinking-migration`.